**I saw something called Scite in the Claude marketplace. What is it supposed to do, and can I actually use it with Claude?**

Yes, you can. Scite has a listing in the Claude marketplace at claude.com/marketplace/plugins/scite, and the page carries an "Add to Claude" button for adding it. The tagline on that page reads "Evidence-based answers grounded in research." In the listing's own description, Scite delivers answers grounded in peer-reviewed research, and that research is something you can verify yourself. That description is the listing's claim about the product, so read it as Scite's account of what it offers: answers that rest on peer-reviewed work a user is able to check.